On a data team, Noor maintains pipeline code in a large repository. Her request for a cloud review stops with a complaint that her branch and `main` have no commit in common, and she is unsure whether she downloaded the full history.

The message, `Could not find merge-base`, comes from ultrareview in Claude Code, the review launched with `/code-review ultra` or `claude ultrareview`. It reviews the diff against a base branch and needs a merge-base, a commit both branches share. Two fixes apply. If another branch is her real base, she passes it explicitly:

```text
/code-review ultra <branch>
```

If her clone might not have full history, she fetches the rest and reruns the review:

```bash
git fetch --unshallow origin
```

The second command is only for clones missing history. On a complete clone it fails with `fatal: --unshallow on a complete repository does not make sense`.